**The subagent stall timeout in Claude Code is a fixed `600000` ms by default, right? I'm tuning a Python Agent SDK service and want to confirm.**

That was always the default before Claude Code v2.1.257, but it now depends on another setting. `CLAUDE_ASYNC_AGENT_STALL_TIMEOUT_MS` is the stall watchdog for subagents. Its default is tied to the stream watchdog, which aborts a request whose response body stops streaming after the headers arrive.

While the stream watchdog is on, as it is by default, the stall timeout defaults to `CLAUDE_STREAM_IDLE_TIMEOUT_MS` plus 5 minutes. That sum is still `600000` when the idle timeout is at its `300000` default, and it grows if you raise the idle timeout. With the stream watchdog disabled, the default is `600000`. To pick your own value, pass the variable through `ClaudeAgentOptions.env`.